# Code review: Financial Dashboard state for the email agent demo

**Context:** A pull request implements the Financial Dashboard from the UI State and Components Specification, the TypeScript design spec for the email agent demo in `anthropics/claude-agent-sdk-demos`. The review checks it against that design, which is not a record of shipped behavior.

**1. The template is incomplete.** The draft of `financial-dashboard.ts` has only an ID and a name. Every example UI state file exports a `config` constant typed as `UIStateTemplate` over its state type, with four fields: `id`, `name`, `description` and `initialState`. Please match this:

```typescript
export const config: UIStateTemplate<FinancialDashboardState> = {
  id: "financial_dashboard",
  name: "Financial Dashboard",
  description: "Tracks income, expenses, and financial metrics",
  initialState: {
    expenses: [],
    income: [],
    categories: {},
    monthlyTotals: {}
  }
};
```

The file name uses a hyphen, but the state ID uses an underscore.

**2. The HTTP routes need adjusting.** The draft writes state with the wrong method and lists states on the singular path. Reading and writing share one path, and listing has its own plural path:

```
GET  /api/ui-state/:stateId   (read one state)
PUT  /api/ui-state/:stateId   (set or update it)
GET  /api/ui-states           (list every state)
```

**3. Pieces are missing.** The draft includes `spending-chart.tsx` and `add-expense.ts`. The example also calls for `category-breakdown.tsx`, a pie chart of expenses by category, and `transaction-table.tsx`, a sortable table of all transactions. Two more actions belong here: `categorize-expense.ts` to re-categorize an existing expense and `export-financial-data.ts` to export to CSV. The listener `finance-email-tracker.ts` is needed too, since it is the part that extracts financial data from receipts and invoices automatically.